A request written in plain text reaches a Claude Managed Agents (beta) session as an event. The text goes into a block of the form `{ type: "text", text }`, the block goes into a `content` array, and the surrounding event is typed `user.message`. The Anthropic TypeScript SDK sends it with `client.beta.sessions.events.send()`, addressed by the ID of the session that `client.beta.sessions.create()` returned. The event stream should already be open at that point.

```typescript
const stream = await client.beta.sessions.events.stream(session.id);

await client.beta.sessions.events.send(session.id, {
  events: [
    { type: "user.message", content: [{ type: "text", text: "Review the auth module" }] },
  ],
});
```